A session budget in Claude Managed Agents is an optional hard ceiling on spend, supplied when the session is created. While the session runs, the platform keeps pricing everything it consumes at public list rates, and this running total is called the session's list cost. Once the list cost reaches the budget's cap, the platform stops issuing new model requests for that session. A session created without a budget has no such ceiling.